Version 2.6.0 of the Anthropic Python SDK (anthropic-sdk-python), released on 2026-11-05, added support for signing organization members out everywhere. It also carried two error-related additions: error codes for External Key validation failures, and an error code for ramp limit errors. The release came one day after 2.5.0.